**I'd like to summarize whenever a user closes out a topic, not just when the chat gets huge. Does Claude's API allow that?**

Yes. On-demand compaction (beta, sent with the `compact-2026-09-04` header and `"compaction": {"type": "summarize"}`) leaves the timing to your code, and a request may follow any completed turn.

Size is the usual trigger and worth keeping as a backstop, since the conversation must still fit the model's context window when you compact. Estimate the next request in one of two ways: add up token counts from the last response's `usage`, or send the same messages to the token counting endpoint. Pick a limit below the context window and compact once the estimate passes it.